Drawing a checklist on a whiteboard, two engineers at a farm-equipment rental marketplace try to list every test a caller passes before it can touch a customer's conversation records or review files. They have one item so far: "comes from Anthropic".

The trust policy of the transcripts and review roles in the Enterprise Frontier Safeguards (EFS) Terraform setup file for Amazon S3 on Claude Platform asks for more. A caller from Anthropic's AWS account must match `aws:PrincipalOrgID`, `sts:ExternalId`, one of that role's `sts:SourceIdentity` values (purpose names) and that role's own caller ARN pattern. It must also fall outside the pathed-roles pattern, tested with `ArnNotLike`.

A Deny adds a last check for removal. `OnlyNamedRolesMayRemove` refuses `sts:AssumeRole` with the removal source identity to any principal that is not among the role's named removal callers. Customers run only the **Connect storage** dialog box's file; the published copy is for review.